**Q: Need Canopy's brand hex codes. Background's plain white and text is black, right?**

Not quite. The Canopy build plan in Anthropic's archived riv2025-long-horizon-coding-agent-demo repository chooses a warm off-white page background, #FAF9F6, instead of pure white, and charcoal primary text, #2D3748, instead of pure black. Its four primary colors are Forest Green #1B4332, the main brand color used for the nav bar; Sage #52796F as the secondary color; Amber #D4A373 as the accent for CTAs, active states and links; and Deep Teal #2D6A4F for hover states. A dark theme is defined too, with a page background of #1A1F2E.